# One Name, Two Places: The `openTelemetry` Setting in the Anthropic TypeScript SDK

The key `openTelemetry` shows up in two positions in `@anthropic-ai/sdk`, and the position determines its reach. Given to the `Anthropic` constructor, it configures that client's OpenTelemetry tracing. Given in the request options of a call, it affects that call alone.

## On the constructor

An object value can name a particular tracer provider, the OpenTelemetry object that produces spans, and can select a content mode under `traces`:

```typescript
const client = new Anthropic({
  openTelemetry: { tracerProvider: provider, traces: { contentMode: "content" } },
});
```

Note the nesting: `tracerProvider` sits directly inside `openTelemetry`, whereas `contentMode` is one level deeper, inside `traces`.

The value `false` disables tracing for the client being built:

```typescript
const quietClient = new Anthropic({ openTelemetry: false });
```

An application can hold both clients, calling `client` where spans are wanted and `quietClient` where they are not.

## On a single request

A conversation ID is a label such as `conv_42` attached to a call's tracing. It belongs in the second argument of the method, the request options. The first argument is the request body, with `model`, `max_tokens` and `messages`, and the ID does not go there.

```typescript
const message = await client.messages.create(
  { model: "claude-opus-5-6", max_tokens: 1024, messages: [{ role: "user", content: "Hello, Claude" }] },
  { openTelemetry: { conversationId: "conv_42" } },
);
```

## Summary of fields

| Position | Value | Effect |
|---|---|---|
| Constructor | `{ tracerProvider, traces: { contentMode } }` | Sets the provider and content mode |
| Constructor | `false` | Turns tracing off for that client |
| Request options | `{ conversationId }` | Sets the conversation ID for one call |